Without extra configuration, Claude Code talks directly to Anthropic's API. Someone who gets Claude through Microsoft Foundry, Amazon Bedrock, or Google Cloud's Agent Platform can point the Claude Code extension for VS Code at that provider by following the provider's setup guide and saving its environment variables. Before those two steps, the sign-in screen needs to be switched off: search VS Code's settings for `claudeCode.disableLoginPrompt` and check the box, which is labeled **Disable Login Prompt**.